Replit is an agentic software creation platform. It uses Claude on Google Cloud's Agent Platform so that anyone can build and deploy software applications by describing them in natural language, with no coding experience required. Anthropic's customer case study on Replit lists the company under the software industry, gives its size as small and its location as North America, names the Claude Platform as the product it uses, and names Google as the partner.